**When Claude Desktop migrates from our cloud provider to Claude Enterprise, does all the old history get uploaded to claude.ai? I'd like to know what leaves the machine.**

Migrated sessions aren't uploaded that way. They stay on the computer and don't sync to claude.ai, but continuing one sends its content to Anthropic. Several other items go to the user's account: uploaded skills, added instructions, added memory, plugin marketplaces, and the tool on/off switches of local MCP servers other than desktop extensions. Claude also sends standard usage data. If **Chat and Cowork unified** is on for a user, project details such as name, description, and instructions go to their Claude account as well, and scheduled tasks in the Claude tab can move to the cloud.